Five small scripts at a concert venue operator each call a different part of the Claude Compliance API, and each builds its own headers. A developer merging them into one shared shell function wants to know what belongs in the common part.

The `anthropic-version` header belongs there. It must be sent on every Compliance API request and set to an available API version, for example `2026-10-21`. Endpoints treat a missing header inconsistently: some return a 400 `invalid_request_error`, and others process the request as version `2023-06-01`. Always sending it lets the same code work on every endpoint.

```bash
compliance_get() {
  curl --fail-with-body -sS "https://api.anthropic.com$1" \
    -H "x-api-key: $ANTHROPIC_COMPLIANCE_ACCESS_KEY" \
    -H "anthropic-version: 2026-10-21"
}

compliance_get "/v1/compliance/activities?limit=1"
```

The base URL and `x-api-key` header shown here apply to organizations that use a Compliance Access Key or an Admin API key.